A team whose Claude access runs through Microsoft Foundry has two decisions in a C# project: what to install and how to authenticate. The Anthropic C# SDK answers the first with its `Anthropic.Foundry` NuGet package. For the second, the team can pass explicit credentials or use `DefaultAnthropicFoundryCredentials.FromEnv()`. The class that is used with those credentials is `AnthropicFoundryClient`.